Two different price lists can apply to one user question. Say Claude Opus 5.5 declines it and Claude Opus 4.8 then answers. The declined attempt, if it is billed, is charged at Claude Opus 5.5 prices, while the answering attempt is charged separately at Claude Opus 4.8 prices and added on top. Nothing extra is charged for declining or for switching models. Claude Platform calls the first event a refusal and the move to a second model fallback.